**`/v1/vaults/{vault_id}/credentials/{credential_id}`**

The path `/v1/vaults/{vault_id}/credentials/{credential_id}` addresses a single credential in the beta Claude API for vaults. Three HTTP methods act on it: `GET` retrieves the credential, `POST` updates it, and `DELETE` deletes it. The `{vault_id}` segment names the vault, and the `{credential_id}` segment names the credential within that vault.

```
GET /v1/vaults/{vault_id}/credentials/{credential_id}
POST /v1/vaults/{vault_id}/credentials/{credential_id}
DELETE /v1/vaults/{vault_id}/credentials/{credential_id}
```